Cloning a repository requires outbound HTTPS to your git host, and installing Claude Code requires it to `claude.ai` plus the download hosts reached through its redirects. Outbound HTTPS to `api.anthropic.com` is required as well, along with a clock kept in sync with real time; NTP is one way to do that. A machine or container must meet these conditions to serve as a runner host, where cloud sessions execute in a Claude Code self-hosted environment (public beta, Team and Enterprise plans).